Odds ratios with 95% confidence intervals, prevalence rates, number-needed-to-treat and least-squares means (LSMEANS) with standard errors are example formats for reporting a primary endpoint. Alongside the format, a protocol describes its checks of the assumptions some analyses require, such as proportional hazards, transformations or, when appropriate, nonparametric tests, and identifies which of its Section 9.3 analysis populations apply. These items are listed under 9.4.2 Analysis of the Primary Efficacy Endpoint(s) in FDA-Clinical-Protocol-Template.md, part of Anthropic's clinical-trial-protocol skill in anthropics/healthcare.